One configuration template drives all the Claude workloads at a news archive. The developer copies its block of request options into the definition of a new Managed Agents agent that files old articles by topic, hoping to stop the agent from deliberating over simple filing decisions.

The `thinking` option has no place to go. A Managed Agents agent definition has no `thinking` field, so thinking, the reasoning Claude does ahead of its answer, can be neither switched off nor configured that way. It is always on, and Managed Agents chooses the thinking configuration.

The developer should leave `thinking` out of the agent definition and set effort on the agent's model instead. Effort changes how readily and how deeply Claude thinks, and lowering it suits routine work that costs too much or takes too long. A session reports thinking with an `agent.thinking` event, which carries no text.